Elena writes data pipelines and works with Claude Code on Amazon Bedrock in bursts, often leaving for twenty-minute meetings. She wants cached prompts to last through those gaps. Her teammate Sam, chasing an odd result, wants caching out of the picture entirely.

Each has an optional environment variable. The prompt cache's TTL, its time to live, is 5 minutes by default. Elena requests a 1-hour TTL instead:

```bash
export ENABLE_PROMPT_CACHING_1H=1
```

She should weigh the cost, because the 1-hour TTL is billed at a higher rate than the 5-minute default. Sam disables prompt caching:

```bash
export DISABLE_PROMPT_CACHING=1
```

In PowerShell the equivalents are `$env:ENABLE_PROMPT_CACHING_1H = "1"` and `$env:DISABLE_PROMPT_CACHING = "1"`. Prompt caching may not be available in all Amazon Bedrock regions.